**`view` query parameter on memory endpoints (Amazon Bedrock, beta)**

`view` is an optional query parameter of type `BetaManagedAgentsMemoryView` on the Claude API's beta memory endpoints on Amazon Bedrock. It decides whether a `memory` or `memory_version` in the response includes its `content`, the text of the document. A memory is a text document at a path inside a memory store. The default depends on the operation. Retrieve operations use `full` when `view` is not set, while list, create and update operations use `basic`.